Your account team is the place to turn when the Claude Code GitHub Enterprise Server guide leaves you short of a finished setup for Claude Tag. An admin may not be able to complete every step alone, because registering a GitHub Enterprise (GHE) host with a Claude organization is only partly self-serve. Plan for that possibility when bringing a GHE host to Claude Tag.